The `anthropic-ratelimit-*-limit` and `anthropic-ratelimit-*-remaining` headers are two families of Claude API response headers, where the asterisk is a wildcard in the header name. Headers ending in `-limit` show the caller's rate limits. Those ending in `-remaining` show how much quota remains. Both are worth checking, along with `retry-after`, when a request fails with a 429 `rate_limit_error`.